**Q: I've wired up plenty of REST APIs, so I'm guessing that changing a session in Claude's beta Sessions API means a PATCH or PUT to the session's URL. Correct?**

No, Update Session uses `POST`. In the beta Sessions API on the Claude platform, one session is addressed at `/v1/sessions/{session_id}`, and three methods act on that path: `GET` retrieves the session, `POST` updates it, and `DELETE` deletes it.

```
GET    /v1/sessions/{session_id}    Get Session
POST   /v1/sessions/{session_id}    Update Session
DELETE /v1/sessions/{session_id}    Delete Session
```

Watch the path when you send a `POST`. With a session ID it updates that existing session, while `POST /v1/sessions` without an ID is Create Session.